Elena, a purchasing manager, is sketching how an assistant should choose among five vendors of sleeping pads. Her draft has it look up each vendor with a separate tool call and then write a paragraph weighing one quote against another. She asks whether that is a sensible design.

The `supplier-selection` skill in Anthropic's StockPilot workshop (repository anthropics/cwc-workshops) takes the opposite approach, and it states its reason: "Ranking suppliers is arithmetic, not judgment." It therefore tells Claude to write and run a short Python script through code execution: "Compute it in Python via code execution — do not reason about it in prose."

The skill rules out three things: reasoning about the ranking in prose, calling a tool per supplier, and comparing quotes by describing them. Both halves of Elena's draft appear on that list, and one script that scores all the candidates replaces them.